Knowing when a customer-managed encryption key (CMEK) stops or resumes working on Claude Platform takes three habits. Alert on the three `cmek_key` errors that the Messages API returns. Catch up on missed events on a regular schedule. And receive organization webhooks (beta, Claude API), where a key that your key management service keeps refusing is announced as `external_key.failed`, and a key that works again on a later use as `external_key.recovered`. The `external_key` wording is the Admin API's: it calls a CMEK an external key.